**Welcome note for a developer joining the agent team**

Our service runs on Claude Managed Agents, which is in beta under the header `managed-agents-2026-04-01`, and we create its sessions with async tools turned on. Several of our tools take minutes. Without the feature, the agent goes silent for that long and users can't ask it anything until the tool returns. With it, the agent writes short scripts, issues its tool calls from them, and stays free to work and reply while the calls run. Our side of the arrangement has two parts: we enable the feature when the session is created, and we answer each call as its event comes in.

The Python service enables it like this:

```python
session = client.beta.sessions.create(
    agent=agent.id,
    environment_id=environment.id,
    async_tools={"type": "enabled"},
)
print(session.id, session.async_tools.type)  # sesn_01... enabled
```

If you work in another SDK, look for `asyncTools` in Java and PHP, or `AsyncTools` in C# and Go.

Before you change an agent's configuration, remember that the setting covers the primary thread, subagents and the threads of workflow runs. The main agent's model has to support async tools, and so does the model of each predefined agent that it lists for subagents or workflows. You also need an agent environment and the latest version of the SDK or CLI.

The habit to learn first concerns when to act. Keep the session's event stream open and respond to each tool call's own event. `session.status_idle` is not a dependable cue, and neither is a webhook: while other work continues, the session remains `running`, so either signal might never come and the call would sit unanswered.